# Self-test: sign-in, telemetry and regions in Claude Code 2.1.335

Each statement concerns Claude Code 2.1.335, released on December 3, 2026. Decide whether it is true before reading the answer.

**"The Telemetry row of `/status` confirms that data reached the organization's collector."**
False. Claude Code can't tell whether the data arrived, so the row was changed to state what the session is set to send.

**"A gateway sign-in through an identity provider can be completed on a Linux machine with no display."**
True. The release added a way to finish signing in to an organization's gateway from `/login` in that situation, and also over SSH.

**"After choosing to sign out in the VS Code extension, you are certainly signed out."**
False. With no Claude view open, a failed sign-out was changed to show an error, and the user may stay signed in. Behind a process wrapper, the notice reports where the sign-out ran.

**"On Amazon Bedrock, a main model that is the small fast model spelled differently uses `ANTHROPIC_SMALL_FAST_MODEL_AWS_REGION`."**
False. From this version, Bedrock and Mantle requests for such a main model go to the main AWS region instead of the region in that environment variable.